**Where a nonprofit admin finds a rollout plan for Claude**

An administrator who has to take Claude from initial setup to broad use at a nonprofit can follow a set order of work: first technical setup and access, then first users and early wins, then scaling and integration, and finally advanced use cases and impact. Those stages are named Foundation, Activation, Acceleration and Expansion. Together they make up the flexible, self-paced framework in the Claude for nonprofits partnership success guide for admins.